Creating a Workload Identity Federation rule from the create-tunnel modal in the Claude Console leaves the OAuth scope locked. The locked value covers the MCP tunnels API: revealing and rotating the tunnel token, registering and archiving CA certificates, and the create, list, get, and archive operations on tunnels. Its name is `workspace:manage_tunnels`.